`organization_id` and `workspace_id` are fields in the `data` object of a Claude Managed Agents session webhook that say where the session belongs. They sit beside `session_id`, which identifies the session, and `type`, which names the event, such as `session.status_idled`. In a sample payload their values are `"8a3d2f1e-..."` for the organization and `"c7b0e4d9-..."` for the workspace. Like the rest of the thin payload, they are identifiers only, and the session's current state has to be fetched from the API.